Planning a second product line, an engineer at a meeting-notes company assumes that a fresh workspace will let her turn on HIPAA readiness beside the existing product. Her organization on Claude Platform on AWS already has a Zero Data Retention (ZDR) arrangement.

A new workspace isn't enough. HIPAA readiness applies to a whole organization, and enabling it in the Claude Console requires an organization without ZDR. She needs to set up a separate organization in another AWS account.

That separate organization also needs an active private offer for Claude Platform on AWS of its own. After the offer is accepted, the **HIPAA compliance** card can take a day or more to appear, and she signs in with the Admin role to use it. Enabling is permanent. If these requirements can't be met, she contacts her Anthropic account representative or the Anthropic sales team.